When an agent built on the Claude API needs shell access, file editing or stored memory and must remain within zero data retention (Legacy ZDR or the beta EFS ZDR) or HIPAA readiness, client-side tools fit both arrangements. Shell commands and text edits are carried out in the developer's own environment, and memory lives in client-side storage whose retention the developer decides. On `/v1/messages`, these capabilities come from the bash tool (`bash`), the text editor tool (`text_editor`) and the memory tool (`memory`).